**The `refresh` object of an `mcp_oauth` vault credential**

`refresh` is an optional object on an `mcp_oauth` credential (OAuth for a Model Context Protocol server) in the Claude API's beta endpoint `POST /v1/vaults/{vault_id}/credentials`. With it, the API gets a new access token when the current one expires. Four fields are required: `client_id` (up to 1024 characters, unchangeable after creation), `refresh_token` (up to 8192), `token_endpoint` (the URL used to refresh, up to 2047) and `token_endpoint_auth`.

```json
{
  "auth": {
    "type": "mcp_oauth",
    "access_token": "YOUR_ACCESS_TOKEN",
    "mcp_server_url": "https://mcp.example.com",
    "refresh": {
      "client_id": "YOUR_CLIENT_ID",
      "refresh_token": "YOUR_REFRESH_TOKEN",
      "token_endpoint": "https://auth.example.com/token",
      "token_endpoint_auth": { "type": "none" }
    }
  }
}
```